The project ID and the user profile ID on an Enterprise Frontier Safeguards (EFS) request to Claude on Amazon Bedrock have separate failure modes. Leave out the profile, or send one other than the profile linked to the project, and the result is a 400 error. Leave out the project, and the request can be served without EFS while no error appears. A platform serving end customers therefore includes both on each EFS request and sends it to the `bedrock-runtime` endpoint in the Region of that project.